For a person who wants Claude's answers to reflect what they really eat, the Claude marketplace offers a connection to an AI nutrition coach called Alma. In the words of its listing, a connected user can "Ask Claude questions about your actual diet, get personalized guidance, and close nutritional gaps faster."